By default, Claude Desktop in a third-party (3P) deployment picks the OpenSSH program for SSH sessions by taking whichever `ssh` comes first on the user's PATH. An administrator who wants a specific OpenSSH program to run can name it by absolute path. The 2026-09-04 release, v1.46388.1, introduced the key for this purpose in beta, under the name `sshClientPath`.